**Avoiding a duplicated opening after a resume**

Gluing the saved fragment `"An ind"` onto the finished text of a resumed Claude answer would repeat those characters, because the finished block already begins with them. A block interrupted at `max_tokens` is reported for information as an `incomplete_text` item. On completion it comes back whole, with everything written before and after each pause. Take it from `content` and skip any joining logic. Resumable Messages, a beta on the Claude API, delivers completed blocks this way.